The `stream=True` option of `client.messages.create()` is the low-memory streaming path in the Anthropic Python SDK for the Claude API. The call hands back a raw event iterator, which suits code that needs the events and nothing more. It comes with a limit: the SDK performs no final-message accumulation in this form, so no assembled message is waiting when the loop ends.

```python
for event in client.messages.create(
    model="claude-opus-5-6",
    max_tokens=64000,
    messages=[{"role": "user", "content": "Describe a lighthouse"}],
    stream=True,
):
    print(event.type)
```

The recommended helper, `client.messages.stream()`, is the alternative when accumulated state is wanted.